**How much of a Claude agent to hand off**

Developers building with Claude tools, the functions they expose for Claude to call, can decide how much machinery to keep. Keeping everything means coding the loop that watches for `stop_reason: "tool_use"`, runs the function and feeds back the result. Handing off only that loop means using the tool runner, a beta feature of the Claude SDKs. For those who want Anthropic to take on the entire agent, not just the loop, the option is managed agents.